A setup wizard for an open-source spend-tracking tool has one field labeled "Anthropic key," and its maintainer has to write help text telling people what to paste. The tool reads Claude token counts and costs, and its users come from two kinds of organization.

The help text needs two branches, because the credential for Claude Platform's beta Usage and Cost Analytics API (`/v1/organizations/analytics/usage` and `/v1/organizations/analytics/cost`) depends on the organization type:

- **Console organization:** an Admin API key (`sk-ant-admin...`), or an `org:admin` OAuth token.
- **Claude Enterprise organization:** a key with the `read:analytics` scope.

The endpoints are the same for both groups. For Console users, the SDKs and the `ant` CLI read the key from `ANTHROPIC_API_KEY` and the token from `ANTHROPIC_AUTH_TOKEN`. Organizations on Claude Platform on AWS or Claude Models on Google Cloud (Anthropic managed) authorize through their cloud's permissions instead.